**`~/.claude/agents/` in Claude Code**

`~/.claude/agents/` stores subagent definitions that Claude Code makes available across all your projects on the machine. The format is the one used in a project's `.claude/agents/`: a Markdown file with `name` and `description` frontmatter that defines a subagent with its own system prompt, tool access, and optionally its own model. Either you or Claude can invoke a subagent, and each one runs in its own context window.